A gym chain's software engineer is building an internal tool that displays the opt status recorded for each phone number on a Zoom Phone texting campaign and lets staff change it. She asks whether one permission covers both jobs. The Zoom plugin for Claude lists two in its granular scopes reference (`skills/oauth/references/granular-scopes.md`, in `partner-built/zoom-plugin` of anthropics/knowledge-work-plugins), which matches Zoom API endpoints to OAuth scopes.

The endpoint "List opt statuses of phone numbers assigned to SMS campaign" takes `phone:read:sms_campaign_number_opt_status:admin` or `phone:read:sms_campaign_number_opt_status:master`. The endpoint "Update opt statuses of phone numbers assigned to SMS campaign" takes `phone:update:sms_campaign_number_opt_status:admin` or `phone:update:sms_campaign_number_opt_status:master`. The resource name is identical in both; only the action changes, from read to update. Her display screen needs the first and her editing screen needs the second.